A podcast-research tool has Claude browse guests' personal websites. One site owner writes to ask why visits are coming from the tool maker's servers. The developer had assumed that Anthropic's systems were loading the pages.

With the browser use tool (`browser_toolset_20260801`), they aren't. It is a client toolset: your application runs every call against its own browser automation, and nothing runs on Anthropic's side. The sites Claude visits therefore see the network identity of your executor, the code that drives the browser. In the other direction, page content reaches the Claude API only as the tool results you return.

Pages from the open web can contain text written to manipulate Claude, and its actions can have real effects. Before enabling browser use in the product, inform end users of the relevant risks and obtain their consent.